Kenji maintains a Python summarizer in which the model name is typed inside the function body. Whenever a colleague wants a different Claude model for another batch of documents, he copies the whole function and edits one string.

The Claude Cookbook guide "Summarization with Claude" (August 2024) avoids this by making the model a function parameter with a default, so different models can be chosen more easily depending on the task. A shortened version of its sublease function looks like this, where `client` is the API client:

```python
def guided_sublease_summary(text, model="claude-sonnet-5-5", max_tokens=8192):
    prompt = f"""Summarize the following sublease agreement.
Wrap your entire summary in <summary></summary> tags.
{text}
"""
    return client.messages.create(
        model=model,
        max_tokens=max_tokens,
        messages=[{"role": "user", "content": prompt}],
        stop_sequences=["</summary>"],
    )
```

Calling `guided_sublease_summary(text)` uses `claude-sonnet-5-5`. Passing another model name as `model` changes the Messages API request with no edit to the function, so Kenji deletes his copies.